**Editing messages in a Cowork project's chat**

Editing a message that Claude has already answered in a Cowork project's chat doesn't always bring a new reply. If the edit changes nothing, such as a typo fix, Claude might not respond again. If the message started a thread that is now resolved and whose work was stopped before it was done, the edit waits and goes to the thread with the next message there. This applies where the organization deploys Claude Desktop with its own model provider and has turned on the project coordinator.